Most requests from the customer support team at Yusuf's company are routine, and as Claude Enterprise admin he has been sending reminders asking agents to pick a lighter model. Few remember.

Efficient mode does this for the unified Claude experience, the merged Chat and Cowork. It keeps unified Claude on Sonnet and Haiku models, and new sessions start on Claude Sonnet 5.5 at low effort. Yusuf can turn it on for the whole organization on the Models page, or for specific custom roles, which suits a support-only change. Other products aren't affected by it. Separately, the organization's model allowlist, its list of permitted models, applies to unified Claude as well.